Gem appears in the Claude marketplace on claude.com as a plugin, at claude.com/marketplace/plugins/gem. Its tagline reads "Access, analyze, and manage your Gem data in Claude." The data in question is recruiting data: the listing invites users to connect Gem with Claude "to bring your recruiting data to where you work." An "Add to Claude" link on the page opens in a new tab.